You can't pick your own key for an Enterprise Frontier Safeguards (EFS, beta) workspace on Claude Platform on AWS until it exists and Anthropic knows about it. Working backward, selection needs registration under **Encryption keys**, registration needs a key made in AWS KMS in the workspace's region, and the sample policy for that key needs the compartment ID of a workspace that already exists. So the workspace is created before anything else. The last move, which becomes permanent when you save, is choosing the customer-managed key under the workspace's **Encryption key** setting.